**Q: We just enrolled in Claude centralized management. Where did SSO, SCIM and the domain settings go?**

They moved to the parent organization console at admin.claude.com, which parent owners and admins run (centralized management is in beta on Enterprise plans).

- **SSO and Require SSO** are on the Identity providers and Domains pages. They cover sign-in for your verified domains, for Claude and Console, and Require SSO is set per domain.
- **Directory sync (SCIM)**, which provisions users and groups from your identity provider, is on Identity providers.
- **Domain verification**, which verifies the email domains your users sign in with, is on Domains.
- **Connector domain restriction**, which limits connectors on your domains to accounts in your enterprise, is also on Domains.